Three very different texts, one a lengthy structured spec sheet, one a brief emotional story and one a sectioned pitch of benefits, came from the same water bottle task and the same prompt template. What separated them was the pair of values filled in for each worker LLM, shown in this Python loop body:

```python
worker_input = self._format_prompt(
    self.worker_prompt,
    original_task=task,
    task_type=task_info["type"],
    task_description=task_info["description"],
    **context,
)
```

The orchestrator LLM set `task_type` and `task_description` per subtask. This result was recorded in the sample run of the Claude Cookbook's orchestrator-workers tutorial, dated December 19, 2024.